**I ported my tool-handling loop from a single-agent session, and it only wakes up on `requires_action`. Is that enough once the agent starts workflow runs?**

No, change the trigger. In Claude Managed Agents (beta), a dynamic workflow run spreads work across several threads, each one an agent with its own context. When one of those threads calls a tool that your client must answer, the other threads may still be busy. As long as they are, the session keeps reporting `running` and emits no `session.status_idle`, so a loop keyed on a `requires_action` idle sits silent while the call waits.

Key the loop on the tool-use events instead. When `agent.tool_use`, `agent.mcp_tool_use` or `agent.custom_tool_use` arrives and needs your answer, handle it right then, whatever status the session shows.